The Flai Google plugin, made by FlaiData for Google Analytics and Google Ads analysis in Claude, includes two components called Ads and Analytics. Its Claude marketplace listing marks each of them with the note "Runs on your computer," so both Ads and Analytics execute on the user's own machine.